**Briefing: FlyBest Hotels — AI Travel Booking**

FlyBest Hotels — AI Travel Booking is a plugin listed in the Claude marketplace on claude.com, at https://claude.com/marketplace/plugins/flybest-hotels-ai-travel-booking. Its purpose is to let a user search for hotels and book them for a trip. The details below are the listing's own claims about the plugin.

**Cost.** The listing describes the plugin as "Free to use."

**Coverage.** The rate comparison that the listing describes applies to luxury hotels.

**Rates compared.** According to the listing, FlyBest Hotels sets two kinds of live rates against each other: public rates and travel advisor rates.

**Details shown with the rates.** The listing names three things that accompany the comparison:

- totals;
- cancellation terms;
- Advisor Exclusive Benefits, the listing's name for extras, of which it gives two examples: breakfast for two or a hotel credit.

Those two benefits are introduced with the words "such as," so they illustrate the category and are not presented as a complete list.

Taken together, the listing presents FlyBest Hotels as covering two stages of arranging a stay. The first is finding a hotel and weighing its public rate against its travel advisor rate, with totals, cancellation terms and benefits in view. The second is making the booking, which the listing names alongside search as something the plugin does.